The test suite for a language-tutoring app came back green, and its developer wants to announce that the app never disturbs Claude's earlier reasoning. The result supports a narrower claim.

With preserved thinking on the Claude API, a thinking block must pass the prefix check, meaning content before it is unchanged. A clean run has no error and no `prefix_binding_mismatch` entry in `input_transformations`. That shows only that the blocks checked were valid, in the sessions that ran.

The run proves nothing in these cases:

* The session contained no thinking blocks.
* The app's code strips all thinking.
* The model doesn't have preserved thinking.
* The beta header `thinking-binding-controls-2026-08-01` wasn't sent, and the model might let failing blocks through without an error.

Before trusting the green result, she should confirm that her tutoring sessions held thinking blocks, used a supported model such as `claude-haiku-5-5`, and sent the header.